Diego runs a small forecasting server and wants clients to see its name and release number. He has been adding top-level `name` and `version` keys to the self-description reply and wonders where they are meant to go.

The Model Context Protocol (MCP) 2026-07-28 specification gives an example `DiscoverResult`, the result of a `server/discover` request, that places them in `_meta` under `io.modelcontextprotocol/serverInfo`:

```json
{
  "resultType": "complete",
  "supportedVersions": ["2026-07-28"],
  "capabilities": {
    "tools": {},
    "resources": {}
  },
  "_meta": {
    "io.modelcontextprotocol/serverInfo": {
      "name": "ExampleServer",
      "version": "1.0.0"
    }
  },
  "instructions": "This server provides weather and resource utilities. Prefer `get_weather` for forecast lookups.",
  "ttlMs": 3600000,
  "cacheScope": "public"
}
```

Diego can model his reply on it. The example advertises tools and resources, steers a model toward `get_weather`, stays fresh for 3600000 milliseconds (one hour), and may be cached across authorization contexts.